Mei, a product designer, must summarize her Claude skill in a few lines and has written only what it does. Anthropic's skills guide says the required description field in a skill's YAML frontmatter must include both what the skill does and when to use it, meaning its trigger conditions. It must stay under 1024 characters and contain no XML tags (< or >). It should include specific tasks users might say and mention file types if relevant.

The recommended structure is [What it does] + [When to use it] + [Key capabilities]. The guide rates this example as good:

```yaml
description: Analyzes Figma design files and generates developer handoff documentation. Use when user uploads .fig files, asks for "design specs", "component documentation", or "design-to-code handoff".
```

It names the job, the trigger phrases and the .fig file type.